Three Claude button phrases begin with "Link your Claude", and the last word tells them apart. "Link your Claude account" and "Link your Claude identity" are two of the six phrases permitted on the sign-in button. The third, "Link your Claude organization", is not among those six; it is the one phrase used on the Linked billing button. Both buttons come from Claude Platform OAuth, which is in beta and might not be suitable for production use.